F6 moves keyboard focus to the next area of the Claude Design editor, and Shift+F6 moves it to the previous area. The areas are the top bar, the canvas, and the properties panel. When something is selected and the properties panel is closed, F6 also stops at the toolbar that floats over the selection. Cmd+F6 on Mac (Ctrl+F6 on Windows) works in place of F6, with or without Shift. Finish editing text first by pressing Escape or Tab, because F6 moves you out of a text edit without ending it.